# Troubleshooting: a permission-related hook in Claude Code is late or silent

**My `PermissionDenied` hook didn't run after I clicked deny.** That event covers denials by the auto mode classifier. It stays silent when you deny a permission dialog, when a `deny` rule matches, or when a `PreToolUse` hook blocks the call. If the classifier did deny the call, check the matcher, which must be a tool name with the same values that `PreToolUse` uses.

**My `permission_prompt` Notification hook fires late in the terminal.** This type signals that Claude needs approval for a tool use or for a sandboxed command's network request. In terminal sessions a timer of about six seconds starts when the prompt appears, and every keystroke defers it. The type shares its timing with desktop notifications, as do `idle_prompt`, `elicitation_dialog`, and `elicitation_url_dialog`, so you only get them when you appear to be away. For an immediate reaction to a tool permission request, use the `PermissionRequest` event.

**It never fires for sandbox network requests.** In terminal sessions that case needs Claude Code v2.1.246 or later.

**I was alerted about a request I couldn't see.** A permission request or elicitation that arrives while another dialog is open is still timed six seconds from its arrival, so the alert can come while it waits behind that dialog.

**It behaves differently in Claude Desktop or the VS Code extension.** These hosts route permission requests to the Agent SDK's `canUseTool` callback. There the hook fires about six seconds after Claude asks, typing doesn't defer it, and it is skipped if you or a `PermissionRequest` hook answer sooner. Before v2.1.233 it didn't fire in such sessions. Setting `CLAUDE_CODE_DISABLE_PERMISSION_PROMPT_NOTIFY_HOOKS` to `1` switches it off in them.